**Q: So I've got a script named ssh at the front of my PATH on Linux, and I figured every command Claude Desktop sends to the server goes through it. But I also see `/usr/bin/ssh` running. Why?**

A: The two programs split the work. On macOS and Linux, while `sshClientPath` (the setting that pins one `ssh` program) is unset and the first `ssh` on the `PATH` is a script, your script makes the connection for Claude Desktop's SSH remote session. The commands, file transfers, and terminals on that connection are then run by `/usr/bin/ssh`. Your script is involved in connecting, but it doesn't handle each later operation, so don't count on it to see every command or transfer.